**Which setting on `AnthropicClient` turns on request logging? I've been hunting for a log level or a debug flag in the C# SDK and can't find it.**

You can't find it because there isn't one: the Anthropic C# SDK has no logging option. To log the requests your application sends to the Claude API, write your own middleware. Create it with `Handler.Create()`, put your logging code in it, and register it by setting the `Handlers` property. Set `Handlers` at the point where you create the client.

If what you want is tracing, the SDK handles that separately through OpenTelemetry. It emits a span for each request once your application's tracer provider includes `AddSource("com.anthropic.sdk.csharp*")`.